Who pays when you use Claude from Slack? Your own Claude account covers direct messages, and your organization covers anything you hand to Claude by tagging it in a channel. A request sent privately to @Claude and a similar request posted in a team channel therefore land on different bills. That is the billing rule for Claude Tag, the Slack integration that Team and Enterprise plans offer as a beta.